**`permissions.blockReadsOutsideWorkingDirectories`**

`permissions.blockReadsOutsideWorkingDirectories` is the Claude Code setting that blocks reads outside the working directories. It continued to block such reads in version 2.1.339 (December 7, 2026), the release that removed a related prompt. Before that version, auto mode asked a one-time question ahead of its first read outside the working directories, and 2.1.339 took that question out.